**Q: My logs show the Claude tool runner complaining that a tool named "wait" wasn't found. I never wrote a tool by that name. Where did it come from?**

The wait tool belongs to async tools, a Messages API feature that lets Claude keep working while a slow tool is still executing. The SDK tool runner (beta) doesn't support that feature, so it treats a call to the wait tool like a call to any tool it doesn't recognize and answers with its unknown-tool error, for example:

```
Error: Tool 'wait' not found
```

Under the runner, Claude waits for each tool's result, and tool functions can't signal that they are still in progress. If you want async tools, replace the runner with a loop of your own. Making your tool functions async won't change the error, because that is unrelated to the feature.